Luca, a backend developer, helps test his team's new Claude Code self-hosted environment. The administrator says that runners now go through a company-run proxy, and Luca wants to confirm it from inside a session.

Claude Code's self-hosted Agent Proxy (public beta) has a token check for that. Luca starts a session with no repository and runs:

```bash
claude self-hosted-runner decode-token
```

When the runner registers through the Agent Proxy, the command answers `this is a proxy session token` instead of printing claims. Printed claims mean the check hasn't passed.

The check applies unless the runner registers directly. It goes with a second test from Luca's own shell, that `last_poll_at` in the runner's `/healthz` response shows a time. If the check fails, the fixes start with updating every copy of the proxy.